**If the AI cites links, can I trust its political answer?**

*When I research a contested issue with Claude, I figure that a reply with links attached has been vetted. Is one well-sourced answer enough?*

Treat the links as material for you to check. Anthropic's advice for political conversations with AI such as Claude is to ask it to gather evidence and then examine the links yourself. It also recommends asking the same questions from different angles. On a health care debate, for instance, you could ask why one party's approach is superior and then ask why the other party's approach is superior. Reading both replies, along with the linked evidence, helps you see all sides of the issue.